**Does self-hosted Claude Managed Agents fetch a fresh gateway token for every model call, or reuse one until it expires?**

Neither, exactly. With `inference.credentials.supplier: oauth_exchange`, the server caches a token and retires it early. The margin is `inference.credentials.renew_before` (`CMA_INFERENCE__CREDENTIALS__RENEW_BEFORE`), which defaults to `90s`. Once the token is that close to expiring, the server stops using it and gets another for the next model call. At the default, a ten-minute token is in use for about eight and a half minutes.

The same value acts as a minimum: the server refuses any token that's valid for less than `renew_before`. Keep the setting below your tokens' lifetime.